A consultant auditing a Claude Code rollout finds that the client has added no plugins. She asks whether the built-in organizational guard still steps into routine work such as describing tools or reading environment variables.

For several events it does not. The guard is the `sec-default` mod, and Claude Code skips the chain (the run of plugin hooks on an event) where the mod would only pass the event on. The condition is that the built-in copy is the only plugin hooking the event. The events are `env.get`, `command.describe`, `tool.describe`, `tool.offer`, `agent.offer`, `agent.report`, `attribution.text`, `prompt.section` and any `vcs` event other than `vcs.diff`.

In that case a `$.env.get` call and the engine's own raises of the other events run no chain, and the answer is the engine's own. `tool.judge` goes further: it is not raised at all where only that copy's hook could run.